Two of Daniel's recurring Claude jobs behaved differently over a long weekend. The accountant's email briefing arrived every morning, yet the job that tidies his receipts folder never ran while his computer slept.

Scheduled tasks in Claude Cowork, which repeat work on a schedule, can run in two places.

**In the cloud**, a task runs on schedule even if the computer is asleep or Claude Desktop is closed. It works with the person's connectors and the files saved to their Claude account. Daniel's briefing is this kind.

**With the computer**, a task that uses a folder or has **Require this computer** on runs only while the computer is awake and Claude Desktop is open. The receipts job uses a folder, so it needed both.

In either place, each scheduled task runs as its own session, and Daniel can review the results like any other task.